A game studio's dialogue generator runs in an Azure Kubernetes Service (AKS) pod. The developer registered the studio's Microsoft Entra tenant with Anthropic, then read the file at `AZURE_FEDERATED_TOKEN_FILE` and handed its contents straight to the Anthropic SDK.

One step is missing. That file holds the Kubernetes-projected service account token, signed by the cluster's OIDC issuer and not by Entra. With Entra Workload Identity, the workload performs a two-hop exchange:

1. Redeem the projected token at `https://login.microsoftonline.com/<TENANT_ID>/oauth2/v2.0/token`, using a federated `client_credentials` grant. Entra returns an access token.
2. Pass the Entra token to the Anthropic SDK as the identity token. In the Python SDK, that means returning it from the function given to `identity_token_provider` on `WorkloadIdentityCredentials`.

The Anthropic federation rule, which matches token claims in Workload Identity Federation, evaluates the Entra-issued token. It does not see the projected file, so the Entra token is the one to decode when writing the rule.